**Q: Checking my mental model: in Claude Managed Agents, Claude gets at its memory through a filesystem, using tools it already has. Correct?**

Correct. In Claude Managed Agents, memory mounts onto a filesystem, and Claude reads from it and writes to it with the same bash and code execution tools that it already uses for agentic work. Saving something learned in a session and looking it up in the next one are therefore both done with those existing tools. Anthropic described this design when it announced memory for Claude Managed Agents in public beta on April 23, 2026, for API accounts.